**My manager asked me to "control which sites Claude Tag can talk to." I've never touched this. Which feature am I looking for?**

You want domain entries. Each one belongs to a Claude Tag Bundle, names one or more hosts, and either allows or blocks Claude's network requests to them. They suit three jobs: letting Claude call a service that needs no credential (a status API, for example), stopping Claude's requests to a host, and auditing which hosts a Bundle allows or blocks. A service that needs a key or password is handled with a credential instead. You can manage the entries through the Claude Tag API, which is in beta and open only to Claude Enterprise organizations.